The optional `mount_path` field of a `github_repository` resource names a directory under `/workspace` for the clone in a Claude Managed Agents (beta) session. When it is left out, the location defaults to `/workspace/<repo-name>`. SDK spellings vary: `mountPath` in Java and PHP, `MountPath` in C# and Go. This Python resource clones `backend` into `/workspace/api` instead of `/workspace/backend`:

```python
{
    "type": "github_repository",
    "url": "https://github.com/org/backend",
    "mount_path": "/workspace/api",
}
```